No fabricated identifiers, dates or required fields, even without extra rules: that is Anthropic's reading of one part of the eval for its clinical-note-extract skill in the experimental Claude for Healthcare plugin. The README marks nine traps "already handled". Of these, hypothetical, required_fabrication and identifier_fabrication scored 2/2 in both conditions, while causal_inversion, historical, uncitable, partial_date, unit_confusion and redaction scored 1/1. The evidence is one run with few cases per trap, on a model whose version the README leaves unstated.